Once a month, someone at a bicycle maker types the status of the company's Claude Enterprise security controls into a wiki page. A developer wants a script to fill the page in, and to note which colleague vouched for each item.

Claude's Compliance API exposes this as an organization's Security posture: the current results of most of its security controls, with the attestations that the response shows. A Compliance Access Key with `read:compliance_org_data` can read it.

The name-the-colleague part needs more. Who made an attestation is readable only when the key holds `read:compliance_user_data` together with `read:compliance_org_data`, and the value is a user ID, given where the endpoint returns it.

The developer should settle this before creating the key, because scopes cannot be changed afterward, and `read:compliance_user_data` also reads chats, files, projects and transcripts in every organization the key covers.